`content_size_bytes` and `content_sha256` are fields of the `BetaManagedAgentsMemory` object, which the Claude API's beta Retrieve a Memory endpoint returns for a text document in a memory store. Both fields are always set. The `content` field behaves differently: it is `null` whenever the response uses `view=basic`. Since the size and hash fields are present under either view, they let a caller detect that a memory changed without fetching its content.